**Q: I've heard the competitive-analysis skill wants each slide headline to state a takeaway instead of naming the topic. Did I get that right?**

A: You did. The design standard of the `competitive-analysis` skill in Anthropic's anthropics/financial-services repository says slide titles are insights, not labels, and it contrasts "Scale leaders pulling away from niche players" with "Competitive Analysis." When the user specifies a title, though, that exact wording is kept. Three more design rules sit alongside this one. Signposts are quantified, so "Margin below 40%" is used instead of "margins decline." Ratings show the actual figure beside the dots, as in "●●● $160B" and not a bare "●●●." Charts are real chart objects, not text tables dressed up to resemble charts.